**Why Meridian picked Claude Sonnet 5**

Claude Sonnet 5 was the model that the fictional consultancy Meridian chose in Claude Academy's August 2026 demo eval. It got 50 of 50 project reports right, as did Claude Opus 5, and it cost $0.0020 per completed task against $0.0046 for Opus 5. Claude Haiku 4.5 came in lowest at $0.0009 per completed task, but it missed Meridian's 90% accuracy floor, the minimum share of correct cases, and so it was not a candidate.